Tracing a great-grandmother means following clues. A genealogy service's agent on the Claude API searches a census index, finds three women with the same name, and must weigh birth years before choosing which ship manifest to open. To force that pause, the developer inserts an extra "reflect on this result" message after every lookup, which clutters the loop.

Adaptive thinking provides the pause without the extra messages. It is the mode in which Claude controls when and how much it thinks, and it is switched on in the request:

```
thinking: {type: "adaptive"}
```

With this setting, Claude automatically interleaves thinking between tool calls, meaning that reasoning can happen after the census result arrives and before the manifest search goes out. Claude also determines the thinking depth per request, so the developer has no token budget to tune.